Writing an incident runbook, Tomás needs to describe what happens, and in what order, once someone halts a misbehaving agent. His team uses the openshell-policy reference in `anthropics/claude-quickstarts` for Claude Managed Agents on NVIDIA OpenShell, where the command is `agentpolicy stop`.

The stop is recorded in the ledger first. From then on the dispatcher hook, which admits sessions to sandboxes, refuses every session the stop covers, and the reviewer, which decides on proposed network rules, decides nothing for them. Next, each covered running sandbox has its network rules replaced with none and is stopped, which ends the worker and every tool it runs. Each covered session is also sent `user.interrupt` so that its turn ends.

His runbook should not promise an instant network cutoff. In the reference's own testing, the network rules took about eight seconds to take effect.